A resume, a time-off request or a ticket can reveal medical, disability, leave-reason or protected-class details about a person. In Anthropic's small-business plugin, none of those details is to be carried forward into a score, a note or any output, and the `hiring-screener` skill's fair-screening rules apply to them. The restriction is written in the personal-data file that the plugin's skills share, `small-business/shared/personal-data.md`.